Ben is writing the confirmation screen for an internal tool that relabels Claude projects. He wants to show the user the project's labels after saving and needs to know what a successful call gives back.

A successful request to Update Project Tags (Claude Admin API, beta for eligible Claude Enterprise organizations) returns HTTP 200 with a `BetaProjectTags` object, which holds a project's tags:

```json
{
  "claude_project_id": "claude_project_id",
  "tags": {
    "foo": "string"
  },
  "type": "project_tags"
}
```

`claude_project_id` identifies the project, `tags` maps tag keys to their values, and `type` is `project_tags`. Ben's screen can read the `tags` map from this response and display each key with its value, using `claude_project_id` to confirm which project was updated.